**Outcome grading versus path grading**

Outcome grading rewards a Claude application for reaching the right answer in an eval, while path grading rewards it for taking one particular route. A grader, the function that assigns the score, should do the first. Insisting on an exact sequence of tool calls, a specific phrasing or a given intermediate step fails any model that solved the task in another valid way. An outcome grader verifies that the answer is correct and appropriately grounded, and it leaves the trajectory open.